**Before I dig into a fault in self-hosted Claude Managed Agents, is there a standard first check? Also, a partner team wants their own access, so who do they ask?**

Start by confirming that you run the latest release. The exception is when you're partway through an upgrade or a rollback, in which case that check doesn't come first. For a failed upgrade, read the logs, fix the cause, and start the new release again.

Access to self-hosted Claude Managed Agents is requested through the Anthropic account team, so that's who the partner team should contact. Anyone who belongs to a Claude Console organization that already has access can sign in to the Claude Console at https://platform.claude.com and switch to that organization.